`/math-proof:siege`, from the math-proof plugin for Claude Code, has to tell its NAME=value settings apart from equations in the problem. A leading token is read as mathematics when its left side is a single letter or is not all capitals, or when its right side is not a whole number. Any "=" further inside the problem statement is mathematics as well. Under this rule MAX_ROUNDS=8 is a setting, while "n=3", "N=pq", "AB=AC" and "f(x)=…" stay in the problem.